**Main transcription events in the Zoom Video SDK for Web?**

There are five key ones, according to the Zoom plugin's live transcription guide in Anthropic's knowledge-work-plugins repository:

- `caption-message` fires when transcription text is received.
- `caption-status` fires when status changes.
- `caption-enable` fires when captions are enabled or disabled.
- `caption-language-lock` fires when the host locks the language.
- `caption-host-disable` fires when the host has disabled captions.

An app subscribes by passing the event name and a handler to `client.on()`, where `client` is the SDK's video client.

```javascript
client.on('caption-status', (payload) => {
  console.log('Caption status:', payload);
});
```

The guide's React example removes its listeners with `client.off()` in the cleanup function of its effect, passing the same event name and handler.